For a weekend project that names paint colors, a hobbyist wants the smallest Python call to Claude Opus 5.6 that won't be rejected, with none of the options piled up in her older scripts.

A Messages API request with a model, an output limit, a user message and an effort level is enough:

```python
client = anthropic.Anthropic()

response = client.messages.create(
    model="claude-opus-5-6",
    max_tokens=4096,
    messages=[{"role": "user", "content": "Suggest names for a dusty sage green."}],
    output_config={"effort": "medium"},
)
```

It has no `thinking` field, no `tool_choice`, none of `temperature`, `top_p` or `top_k`, and no prefilled assistant turn at the end. Adaptive thinking is still on, and effort controls how much the model thinks. Her organization must also meet the model's data retention requirement.

The `max_tokens` values in Anthropic's migration examples, including 4096, are low output limits. She should revisit the number after copying it.